**Worked example: drafting a summary from several Google Docs in Claude**

Priya is preparing a project summary and uses Claude's Google Drive connector to bring her source material into one chat.

She clicks the plus sign, selects "Add from Google Drive," and attaches three planning documents. Claude accepts several Drive files in a single chat, provided that together they fit within the conversation's context window, the amount of content the conversation can hold.

One document carries reviewer comments and suggested edits, and Priya asks Claude to fold that feedback into the summary. Claude can read comments and suggestions in Google Docs, so this works. The same document contains a diagram image, which Claude cannot see, so Priya describes the diagram in her message.

A teammate then revises the second document. Priya doesn't need to attach it again, because a Google Doc added to a chat continues to sync with the most up-to-date version in Drive.

For the output, she first writes "put this in a document" and receives a file to download. She wanted a Google file, so she rephrases: "create a Google doc with this summary." Naming a Google doc, Google sheet, or Google Slides deck, or pasting a link to an existing Google file, is what leads Claude to work in Google rather than produce a local file.

A month later, Priya's access to the third document is revoked. When she reopens the chat, that document's preview is gone and she can't view its contents, but the conversation history is still there.